**Tradeoffs: the last group of levers to test**

Tradeoffs form one of three kinds of latency lever on the Claude API. The group holds fast mode, effort, model choice, thinking off and limits on the longest task. What unites them is an exchange: seconds are gained, and dollars, capability or answers are given up. Unless another priority sets the order, they are tested after request and display settings and after loop and output changes, and each needs an eval.